Before touching production code, a bike shop's developer wants the smallest possible test. The saved chat has two exchanges: one on frame size and one on saddle height. The first should be condensed and the second left as written.

That is keep-tail compaction on the Claude API, a beta feature sent with the header `compact-2026-09-04`. Since the API summarizes every message in a compaction request, the body contains only the first `user` message and the `assistant` reply to it, plus the `compaction` field:

```json
{
  "model": "claude-opus-5-6",
  "max_tokens": 16000,
  "messages": [
    { "role": "user", "content": "I am 178 cm tall. Which frame size should I try first?" },
    { "role": "assistant", "content": "Start with a medium frame and check the reach." }
  ],
  "compaction": { "type": "summarize" }
}
```

The saddle-height exchange is absent here. It goes unchanged into the next request, after the returned block and before the new `user` message.